**All I have is a file ID. How do I fetch the file?**

*Someone handed me an ID like `file_abc123` and said to pull the file with the Anthropic Java SDK. Do I need to construct a request object first, and what do I get back?*

Pass the ID string directly to `client.files().download(...)`:

```java
import com.anthropic.core.http.HttpResponse;

HttpResponse response = client.files().download("file_abc123");
```

The result is a binary `HttpResponse` from the `com.anthropic.core.http` package. The SDK uses that type for API responses that aren't necessarily parsed as JSON, and a file download is such a response. You therefore receive no `FileMetadata` object from this call, unlike `client.files().upload(params)`. The file's content is available through `response.body()`.